**Shared environments as a toolchain source for Claude Tag**

A shared environment is a Claude Code cloud environment that an Owner on a Team or Enterprise plan makes available to every member of the organization. It can carry a setup script, which runs before Claude starts working. An Owner can use that script to install a toolchain that isn't among the pre-installed tools, and then point a Claude Tag channel at the environment so the channel has that toolchain.